**Three things to send once a replacement is written**

Your application has just carried out a `str_replace` that Claude requested through the Claude API text editor tool. Reporting back takes another Messages API request whose `messages` list holds three parts in order: the earlier conversation, the assistant turn in which Claude issued the `tool_use` block, and a user message with the outcome. One sentence can state the outcome, for instance "Successfully replaced text at exactly one location." It travels in a `tool_result` block, which reuses the call's id as `tool_use_id`:

```json
{
  "type": "tool_result",
  "tool_use_id": "toolu_01PqRsTuVwXyZAbCdEfGh",
  "content": "Successfully replaced text at exactly one location."
}
```